The `mcp-tunnel` Secret on Helm and the `data/` directory on Docker Compose are where you delete the setup-created certificate authority (CA) of a Claude Enterprise MCP tunnel. Helm sets four keys to null:

```bash
kubectl -n mcp-tunnel patch secret mcp-tunnel \
  -p '{"data":{"ca.crt":null,"ca.key":null,"ca-pending.crt":null,"ca-pending.key":null}}'
```

Docker Compose removes two files:

```bash
sudo rm data/ca.crt data/ca.key
```

The deletion is irreversible on both, and the server certificate can't be renewed until setup passes, so run setup immediately afterward.